Tomás writes Python scripts for a city library and wants Claude to summarize the annual report. He knows how to open text files, but he is unsure how to turn this kind of file into something he can place in a request. For the Claude API's PDF document block, the file has to be base64-encoded, and the Claude Cookbook PDF notebook does it in four steps with Python's `base64` module:

```python
import base64

file_name = "annual-report.pdf"
with open(file_name, "rb") as pdf_file:
    binary_data = pdf_file.read()
    base64_encoded_data = base64.standard_b64encode(binary_data)
    base64_string = base64_encoded_data.decode("utf-8")
```

The mode `"rb"` opens the file as binary, and `pdf_file.read()` loads its bytes. Next, `base64.standard_b64encode` encodes those bytes, and `.decode("utf-8")` turns the encoded result into a string. Tomás uses that string as the `data` field of the document block he sends to Claude.